A team lead has two analysts and one week to prepare first-time coverage of a retailer. He wants to know which pieces of work can start on Monday and which have to wait.

The initiating-coverage skill in Anthropic's financial-services repository spells out the dependencies among its five tasks. Task 1, company research, can run anytime because it has no dependencies. Task 2, financial modeling, can also run anytime and needs only historical data. Tasks 1 and 2 can run in parallel, so each analyst can take one on Monday. The rest must wait for earlier outputs: Task 3 (valuation) requires Task 2, Task 4 (charts) requires Tasks 2 and 3, and Task 5 (report assembly) requires Tasks 1, 2, 3 and 4. The company research is therefore not a prerequisite until the final assembly.